Which inversion strategy fits depends on how a researcher is stuck. With data in hand and no clear meaning, the recommendation is answer seeking question (Strategy 3). When the original goal is out of reach, it is a comparable goal (Strategy 2). For a mid-project technical barrier, it is unfixing parameters (Strategy 1). The scientific-problem-selection skill of Anthropic's Bio-Research plugin makes these pairings in Phase 2, Select Strategy, of its Problem Inversion Strategies workflow.